Three to five years of historical data must be on hand before the financial model for an initiation report is built, and there are two ways to get it. Claude can extract it from a 10-K filing or financial statements, in which case every line item from the three statements has to be pulled. Alternatively, the user provides a file already holding income statement, cash flow and balance sheet figures for that span. Anthropic's initiating-coverage skill (financial-services repository) labels these Option A, the most common, and Option B in the input check for Task 2, Financial Modeling.